Claude Managed Agents (beta) supports these models for sessions, the agent instances that run within an environment:

- Fable: `claude-fable-5-2`, `claude-fable-5-1`, `claude-fable-5`
- Mythos: `claude-mythos-5-2`, `claude-mythos-5-1`, `claude-mythos-5`, `claude-mythos-preview`
- Opus: `claude-opus-5-6`, `claude-opus-5-5`, `claude-opus-5`, `claude-opus-4-8`, `claude-opus-4-7`, `claude-opus-4-6`, `claude-opus-4-5-20251101`
- Sonnet: `claude-sonnet-5-6`, `claude-sonnet-5-5`, `claude-sonnet-5`, `claude-sonnet-4-6`
- Haiku: `claude-haiku-5-5`, `claude-haiku-4-5-20251001`

The list totals 20 model IDs. Two of them include a date suffix: `claude-opus-4-5-20251101` and `claude-haiku-4-5-20251001`.